**Q: I call the Claude API directly from Anthropic, with no cloud platform in between. Am I paying that regional endpoint premium without knowing it?**

No. The first-party Claude API is global by default. The 10 percent premium you've heard about is a charge on regional and multi-region endpoints, measured against global endpoints, on two partner-operated platforms: Amazon Bedrock and Claude Models on Google Cloud (Google managed). It begins with the Claude 4.5 models: Claude Sonnet 4.5, Claude Haiku 4.5, and Claude Opus 4.5.

The first-party API does offer data residency options, and those come with their own pricing. If you turn one on, estimate the cost from the data residency pricing instead of the cloud endpoint premium.